Provisional mode is how the vendor-ai-review skill, from Anthropic's ai-governance-legal plugin in anthropics/claude-for-legal, runs when the user says "provisional" instead of configuring a practice profile. Its generic defaults are middle risk appetite, lawyer role, US jurisdiction and no playbook, so common vendor-AI risks are flagged from first principles. The reviewer note and every finding block carry the tag `[PROVISIONAL]`. The output ends by recommending `/ai-governance-legal:cold-start-interview` for calibrated results.